The earnings-analysis skill is one of six skills in Earnings Reviewer, a Claude marketplace plugin. The plugin's listing says it creates professional equity research earnings update reports that analyze quarterly results for companies already under coverage. Each report runs 8-12 pages and 3,000-5,000 words, and the listing describes the format as fast-turnaround.